While reviewing lesson plans, a district curriculum coordinator keeps finding a national inquiry indicator written where the state requirement belongs. She wants to know whether a planning tool would make the same swap. The social studies reference of the `k12-lesson-plan-creation` skill, in anthropics/k12-teacher-skills on GitHub, forbids it.

Its reasoning is that the C3 Framework is an inquiry design framework, not a standards document. Claude is told to use C3 for instructional design, meaning the inquiry arc, sourcing, argumentation and civic action. The lesson's content scope and the verbatim wording of the standard must come from the state standard. Two prohibitions follow: Claude is never to substitute a C3 dimension or indicator for the standard, and never to fall back to C3 when a state standard is unavailable.